Oluwaseun wrote a tiny Model Context Protocol (MCP) server with three unit-conversion tools. He edits the list perhaps once a year. Building a system to track subscribers and push change messages feels far out of proportion to the job.

MCP proposal SEP-2549 (created 2026-04-09) names this as a problem of implementation complexity. Without a time-to-live (TTL), both clients and servers must implement notification subscription and delivery infrastructure. Even simple servers whose feature lists change infrequently, or never, must support that machinery if they want clients to stay current.

The TTL gives him a lighter route. His `tools/list` result carries `ttlMs`, the number of milliseconds for which a client should consider the list fresh, and the client fetches it again once it is stale. Since the proposal is kept as a historical record, the current MCP specification decides what is required of his server.